Turning an internal tool into something customers use followed a recurring three-step path among fast-growing startups. The agent was first built with Claude Code, next used inside the company (a practice called dogfooding), and finally promoted to customers if the response warranted it. For that last step, companies often relied on the Claude API, SDK, or Claude Managed Agents. This pattern came up repeatedly in the interviews behind "The Claude Code guide for startups," published August 20, 2026.